So that saving a dashboard link disturbs no other line or block on the Open work page, Claude for Manufacturing skills write it with `put --block "Dashboards" --entry "<title>"`. They do this on first creation of a dashboard and again when a replacement dashboard has to be created. Should the Open work page be unwritable that session, the skill is told to give the URL and explain that the link was not saved and why; a lookup by exact title will locate the dashboard on the next run. The entry written is the dashboard's `## Dashboards` line.